Pasting an API key into a Go source file is the habit to avoid when trying out the Claude API on a development machine. The Go SDK can pick up credentials from `ANTHROPIC_API_KEY`, `ANTHROPIC_AUTH_TOKEN` or an `ant auth login` profile, so local work is best served by the no-argument `anthropic.NewClient()`. One exception remains: code that has to inject one specific key, which is the job of `option.WithAPIKey`.

```go
client := anthropic.NewClient(
    option.WithAPIKey("your-api-key"),
)
```